A junior administrator at a law practice runs the command that sets a colleague's region for the Claude Office add-in. The terminal prints nothing, and he can't tell whether anything happened.

Silence means success here. The `update-user-attrs` command of the `claude-for-msft-365-install` plugin writes per-user extension attributes with a Microsoft Graph PATCH, and a successful PATCH returns 204 with an empty body. To confirm, he reads the attribute back, with the colleague's UPN and the key he wrote (`gcp_region`) filled in:

```bash
az rest --method GET --uri "https://graph.microsoft.com/v1.0/users/<upn>?\$select=extension_c2995f3111e74882b7a7ef9def0a0266_<key>"
```

He doesn't need to wait before checking, because Graph reads are immediately consistent with the write and have no lag. The add-in itself is slower: it gets the value from the user's ID token, and the new value can take up to an hour to appear there.